Designing, building and deploying AI agents for large-scale enterprise clients is the business of an Australian-headquartered firm profiled among Anthropic's customer stories. Behind that agent work sit more than 23 years spent creating AI and data solutions for retail, consumer, financial services, government and health organizations. The company, listed by Anthropic as a large professional services customer in Asia Pacific, is the AI and data analytics firm Quantium.